**Worked example: checking a task against the Superhuman Docs plugin**

A project lead has rough notes from a planning meeting and an existing table of tasks. She wants a write-up to share and a table that is up to date, and she wonders whether the Superhuman Docs plugin for Claude covers the job.

*Step 1: compare the task with the advertised uses.* According to its Claude marketplace listing, the plugin turns rough notes into polished, shareable write-ups and updates existing tables and charts without leaving the conversation. Both of her needs appear there. The listing also says that users can create new docs and tables from simple descriptions and search their content right from Claude instead of digging through the workspace.

*Step 2: look at the tools named for documents and pages.* For documents she finds `document_create`, `document_delete` and `document_outline`. For pages she finds `page_create`, `page_update`, `page_delete` and `page_describe`. That makes three document tools and four page tools.

*Step 3: look at the tools named for tables.* There are ten. Two name the table itself: `table_create` and `table_delete`. Three name columns: `table_columns_read`, `table_columns_manage` and `table_columns_delete`. Three name rows: `table_rows_read`, `table_rows_manage` and `table_rows_delete`. The last two name views: `table_view_manage` and `table_view_delete`.

*Step 4: note what remains open.* The listing mentions charts in its description, yet none of the tool names contains the word chart. It also does not say which tools handle which advertised use, so the lead can confirm that her task is among the stated uses but cannot read an exact sequence of tool calls from the page.